`{"type": "self"}` entries in the roster of a multiagent Claude Managed Agents session follow the coordinator for web tool settings. How `web_search` and `web_fetch` are configured on the coordinator, including `allowed_domains` and `blocked_domains`, is what such an entry works under. The outcome grader, which evaluates outcomes, is a separate case: it runs with neither `web_search` nor `web_fetch`, whatever the coordinator has enabled.